A team weighing Anthropic's tools for reviewing pull requests faces a trade between cost and thoroughness. The Claude Code GitHub Action is a lighter-weight and less expensive choice, and it is still available as open source. The more thorough choice, which sends a team of agents to each pull request and costs more, is Claude Code's Code Review.